**Q: Nonprofit board meeting coming up. What should I have Claude put front and center in the program dashboard?**

Lead with financial health and risk indicators. Those are the data stories board members want from program visualizations, as opposed to the impact narratives that major donors seek or the participant feedback that staff respond to.

Upload your program data to Claude as an XLSX or CSV file, state that the board is the primary audience, and ask it to emphasize those two areas. Mention the decisions that the charts should inform as well. For a working Excel dashboard with formulas and charts, make sure code execution and file creation is enabled in Claude's settings.